A crossword-generator startup keeps an old key policy file in its repository, and nobody remembers which Anthropic organization it was written for. The admin is about to hand Claude the ARN of an AWS KMS key that uses it.

The add-key dialog for customer-managed encryption keys (CMEK) settles the question. On both Claude Platform and Claude Enterprise, it displays an **Organization ID for the key policy**. Before pasting into **KMS key ARN** and clicking **Add**, confirm that this value appears in the policy, in place of the placeholder here:

```json
"Condition": {
  "StringEquals": {
    "kms:EncryptionContext:anthropic:org_uuid": ["<ORGANIZATION_UUID>"]
  }
}
```

The ID is the UUID without the `org_` prefix. Leave the condition in the policy, since verification fails without it. On Claude Enterprise, adding the key is permanent.